Finding the input-token limit for a Claude rate limit group means scanning for the pair whose `type` is `input_tokens_per_minute` and taking its `value`. The same approach works for other limiters, such as `requests_per_minute` and `output_tokens_per_minute`. In the Admin API's Rate Limits API, these `{type, value}` pairs are stored in each entry's `limits` list, shown here with the Python SDK:

```python
import anthropic

client = anthropic.Anthropic()

for entry in client.organization.rate_limits.list():
    for limit in entry.limits:
        if limit.type == "input_tokens_per_minute":
            print(entry.group.type, limit.value)
```